`peer-video-state-change` is the Zoom Video SDK web event that an app listens to in order to show remote participants' video. In the Zoom plugin's pattern, the handler checks `payload.action`: on `'Start'` it attaches that user's video and appends the element, and on any other action it detaches the video.

```javascript
client.on('peer-video-state-change', async (payload) => {
  if (payload.action === 'Start') {
    const element = await stream.attachVideo(payload.userId, VideoQuality.Video_360P);
    container.appendChild(element);
  } else {
    await stream.detachVideo(payload.userId);
  }
});
```